A hedge fund trader wants to know which events would move a stock up or down, and when to watch for them. A report following Task 5 of the initiating-coverage skill, in the equity-research plugin of Anthropic's anthropics/financial-services repository, gives each scenario its own distinct content. The bull case lists the catalysts required, each with expected timing, and the bear case lists downside triggers, each with a likelihood percentage:

```
1. [Specific catalyst] - Expected timing: [date/quarter]
```

```
1. [Specific risk event] - Likelihood: [%]
```

The base case explains why it is the most likely scenario and uses a weighted-average target. The Scenario Comparison then supplies a table of key metrics, an analysis of probability-weighted outcomes, a risk/reward assessment and a path dependency discussion. He reads the bull case for dates and the bear case for odds.